Multiagent sessions in Claude Managed Agents (beta, header `managed-agents-2026-04-01`) share vault credentials across all of their threads. A vault is a set of stored credentials, attached through `vault_ids` when the session is created. An agent in such a session authenticates with those credentials when its own definition declares the matching MCP server, meaning the server at the URL that the credential's `mcp_server_url` names.